On her second week at a large retailer, a junior developer is asked to connect an internal tool to an AI assistant. She has never built a Model Context Protocol (MCP) server, and because she works at a big company she assumes that the community channel for big companies is where beginners like her should ask how to start.

The MCP Enterprise Interest Group (Enterprise IG) is the wrong place for that question. General MCP support and onboarding are out of its scope. The group concentrates on enterprise deployment challenges and leaves introductory MCP topics aside, whatever the size of the asker's employer.

It becomes relevant to her later, if her team runs MCP in production and meets a gap that the protocol does not address, such as failover across regions or rolling out servers across many different client environments.